Giulia Khan keeps a home-repair blog with step-by-step guides and a page of common questions. She has read that these pages should carry structured data, but she doesn't want to write it by hand.

The SearchFit SEO plugin for Claude Code produces it with one command:

```
/generate-schema
```

The output is JSON-LD, a format for structured data, and it comes ready to paste into a page. The command supports Article, Product, FAQ, HowTo and more schema types. Giulia's repair guides fit HowTo, her questions page fits FAQ and her ordinary posts fit Article. If she starts selling tools on the site, the Product type is supported as well.